Processing Zoom meetings from only certain hosts takes a three-part check inside `ws.on('message')`, after the message is parsed into `event`:

```javascript
if (event.event.startsWith('meeting.') && 
    event.payload.object.host_id &&
    !allowedHosts.includes(getHostEmail(event.payload.object.host_id))) {
  return; // Skip this event
}

processEvent(event);
```

All three conditions must hold for an event to be skipped, so non-meeting events and meeting events without a `host_id` still reach `processEvent`. The Zoom plugin for Claude shows this in its WebSockets event reference, with the permitted host emails kept in an array named `allowedHosts`.